**Replacing a characters-divided-by-four estimate**

*Our C# code guesses prompt size for Claude by dividing string length by four. Does the SDK offer a real number, and what type does it come back as?*

It does. The Claude C# SDK has `client.Messages.CountTokens`, which takes its own parameter class, `MessageCountTokensParams`, holding the model and the messages. The call returns a `MessageTokensCount`, and the count is its `InputTokens` property, a `long`:

```csharp
MessageTokensCount result = await client.Messages.CountTokens(new MessageCountTokensParams {
    Model = "claude-opus-5-6",
    Messages = [new UserMessageParam { Content = draftText }],
});
long tokens = result.InputTokens;
```

The method is on the non-beta `client.Messages` path. If your old estimate was stored in an `int`, change that variable to `long`.